`SystemMessageParam`, the Claude C# SDK type for a system instruction added mid-conversation, has a placement rule inside `Messages`. It goes right after a user message. From there, two arrangements are allowed: the system message is the last entry in the list, or an assistant turn follows it. The snippet shows the first arrangement, where the system message ends the list.

```csharp
messages.Add(new UserMessageParam { Content = "Now review the calling code." });
messages.Add(new SystemMessageParam { Content = "From now on, include type annotations." });
```